**Symbols that help but don't carry the meaning**

A user should be able to understand an interface embedded in Claude without depending on its small symbols, which are there as an aid to comprehension. When a developer picks those symbols, the recommended look is a single color and an outlined style, matched to the icon color tokens that the Claude host defines. This is the icon guidance in the visual design guidelines for MCP Apps, Claude's in-conversation interactive interfaces.